A two-person studio makes a tool that drafts product descriptions for furniture catalogs. One founder, used to scripting everything, wants to jump straight to requesting profile approval and hasn't yet prepared the company's organization or a workspace.

For Enterprise Frontier Safeguards (EFS) on Claude Platform, the studio is on the whole-application path: it answers No to the question about end users, holds the key and bucket, and needs one user profile for the entire product. Organization setup comes ahead of approval, so the founder does that first if it isn't done already. When the setup reaches the workspace step, she carries it out in the Claude Console. The Console might ask about end users at that point, and answering **No** with EFS selected creates or selects the user profile that then awaits Anthropic's approval.